**Q: One server I connect to never says how long its results stay fresh. I've been reading that as "cache forever." Another sent a negative number. What should my MCP client do with these?**

Treat both as zero, which is the opposite of caching forever. The field in question is `ttlMs`, the time-to-live in milliseconds. According to version 2026-07-28 of the Model Context Protocol (MCP) specification, when `ttlMs` is absent the client SHOULD assume a default of `0`, meaning immediately stale, and rely on its own caching heuristics or on notifications. A missing value should only occur with older server versions.

When `ttlMs` is negative, the client SHOULD ignore it and treat it as `0`. Servers are required to send a value `>= 0`.